`input_tokens` is the field that carries the token count in a response from the Claude API's `count_tokens` endpoint (`POST /v1/messages/count_tokens`). The value applies to the model named in the request. With the Anthropic Python SDK, it is an attribute of the returned object, so a response stored as `resp` is read with `resp.input_tokens`.

```python
from anthropic import Anthropic

client = Anthropic()
resp = client.messages.count_tokens(
    model="claude-opus-5-6",
    messages=[{"role": "user", "content": open("CLAUDE.md").read()}],
)
print(resp.input_tokens)
```